**One credential covers a session, the other covers them all**

Commands run by an agent in a self-hosted Claude Managed Agents sandbox (beta, header `managed-agents-2026-04-01`) can read whatever environment variables the worker process was given, so a credential's reach determines whether it may enter. A credential that opens all sessions in the environment must stay outside, and that is the environment key. A credential that Anthropic issues for a single session may go in, provided it enters only that session's sandbox and is never logged. That one is the `secret` on the claimed work item.